**Four complaints with a common remedy**

A reviewer can't trace how Claude arrived at a conclusion. A difficult question receives a thin reply. Everyday requests cost more in reasoning than they warrant. Users watching a lengthy agent task have no sense of what is going on. These look like separate problems in an app built on the Claude API, but each one is a reason to adjust the same feature: thinking, which is the work Claude does on a problem before it gives its answer.